**Q: Our old deck says one thing and our sales calls suggest another. Will Brand Voice just hand the contradiction back to me with no advice?**

It is instructed not to leave you there. The guideline-generation skill in Tribe AI's Brand Voice plugin for Claude Cowork tells Claude to raise an open question for any ambiguity it cannot resolve, in this format:

```markdown
### High Priority (blocks guideline completion)
1. **[Question Title]**
   - What was found: [conflicting or incomplete info]
   - Agent recommendation: [suggested resolution with reasoning]
   - Need from you: [specific decision or confirmation needed]
```

High Priority questions are the ones that block guideline completion. Every open question must include an agent recommendation, so that ambiguity becomes "confirm or override" and never a dead end.